At a game studio, artists and writers ask for more Claude Enterprise spending room, and their requests wait until an admin finds time to click through them. The tools developer wants routine cases settled without that wait.

The Spend Limits API supports a scheduled job built on its spend limit increase requests, which are members' requests for a higher cap. The job has three steps:

1. Fetch pending requests from `GET /v1/organizations/spend_limit_increase_requests`, filtering `status[]` to `pending`.
2. Apply the studio's approval policy. For example, auto-approve when the member's current `amount` is below a threshold, and route larger caps for manual review.
3. Resolve each request with `POST /v1/organizations/spend_limit_increase_requests/{id}/approve`, supplying the new cap, or with `POST /v1/organizations/spend_limit_increase_requests/{id}/deny`.

The job needs an Enterprise Admin API key with `read:spend_limits` and `write:spend_limits`. Claude Console organizations can't use this API; it is for Claude Enterprise only.